**Grading RAG answers against reference answers with Claude**

To measure whether a retrieval augmented generation (RAG) system gives right answers from start to finish, one model can grade another model's output. The Claude Cookbook RAG guide of July 2, 2024 did this by showing a grader both the generated answer and a reference answer, then reading a `true` or `false` result from an `<is_correct>` tag. The reasoning sat beside it in an `<explanation>` tag, and a `<content>` element wrapped both. This grader is called an LLM judge, and Claude 3.5 Sonnet filled the role in the recorded evaluation.

```xml
<content>
<explanation>The Generated Answer is missing a critical piece of information ...</explanation>
<is_correct>false</is_correct>
</content>
```